**Private Slack channels and Claude Tag**

A private Slack channel is readable by Claude Tag only from inside it. Membership doesn't change this: even as a member, Claude can't read the private channel from another channel or from a DM. To work with its contents, ask in the private channel itself, and invite Claude there first if it isn't a member. The invite lets Claude work inside that channel and doesn't open it to reads from anywhere else.